The `verifier` agent owns stage 5 of Harness Loop by Thinh Le, a plugin in the Claude marketplace, and it is read-only. It is meant for use after review and per slice as slices land. In one pass it cross-reads every seam from both the producer and the consumer, and it runs the project's recorded checks.